**Reference card: adaptive thinking on three ways of reaching Claude**

Adaptive thinking is the mode in which Claude determines whether and how much to think. Whether a developer requests it, cannot request it, or receives it automatically depends on the route to Claude.

| Route | How adaptive thinking is treated |
| --- | --- |
| Messages API | The `thinking` field takes `type` `"adaptive"` on models that support it, such as Claude Opus 5.6 and Claude Haiku 5.5. |
| OpenAI SDK compatibility | Sending `"adaptive"` produces a 400 error. |
| Claude Managed Agents, models other than Claude 4.5 | Managed Agents applies adaptive thinking itself. The agent has no `thinking` field. |
| Claude Managed Agents, Claude 4.5 models | Adaptive thinking is not used. The agent gets extended thinking with a fixed budget that can't be changed. |

**Reading the second row.** A model's support for `"adaptive"` on the Messages API does not carry over to the OpenAI SDK compatibility endpoint. Code that talks to Claude through an OpenAI SDK must not send that type, and it needs one of the values that the compatibility endpoint accepts.

**Reading the last two rows.** In Managed Agents, adaptive thinking is the general rule and the Claude 4.5 models are the single exception. Extended thinking, the mode used for that exception, has Claude think against a token budget.

**Comparing the two non-Messages routes.** They depart from the Messages API in different ways. OpenAI SDK compatibility rejects the `"adaptive"` value with an error, whereas Managed Agents has no field in which to send it and sets the thinking configuration on the developer's behalf.